**Q: We call Claude directly in one service, through AWS in another and through Google Cloud in a third. I assumed each cloud has its own version and beta strings for creating environments. Do I need three sets?**

One set covers all three. Create Environment (`POST /v1/environments`) is a beta endpoint, and the curl examples for the Claude API, for Claude Platform on AWS and for Google Cloud (Anthropic managed) send the same pair of headers:

```
anthropic-beta: managed-agents-2026-04-01
anthropic-version: 2026-10-21
```

The `anthropic-beta` header names the beta version you want to use, and its date differs from the date in `anthropic-version`, so take care not to swap them. You can define both values once and share them across the three services. The platforms do differ in their URL and authentication method.